User profiles in linked billing (beta) represent a platform's paying customers, and they map one-to-one to Claude Console organizations. Each app allows one profile per customer organization and one customer organization per profile. If an organization is already linked to the app through another profile, a new link is refused. A profile that is already linked to the app can't be linked to a second organization. Moving a link takes two steps: unlink it first, and then link again.